Bringing a person into a Claude Console organization, giving an existing member a different role, and taking a member out all change who has access, so the Admin API treats them as sensitive actions meant for an `org:admin` access token. An invitation goes to `POST /v1/organizations/invites`. For a role change, send `POST /v1/organizations/users/{user_id}`. Removal uses the same member path with another method: `DELETE /v1/organizations/users/{user_id}`.